A response from Claude Sonnet 5.5 may contain no thinking block at all, even when the request passed a `thinking` parameter. Easy prompts and lower values of `effort` in `output_config` make this outcome most likely. It follows from how extended thinking works on this model: Claude Sonnet 5.5 judges how much reasoning a prompt calls for, and it can conclude that the prompt needs none. The name of this mode is adaptive thinking, written in a request as `thinking={"type": "adaptive"}`.